`from_bytes`, `from_url`, `from_base64` and `from_file_id` are constructors in the Anthropic Rust SDK (beta) that create image and document blocks for the Claude API from bytes, a URL, base64 data or an uploaded file. In these examples the bytes and base64 forms also take a media type:

```rust
let chart = tokio::fs::read("chart.png").await?;
let a = ImageBlockParam::from_bytes(chart, Base64ImageSourceMediaType::Png);
let b = ImageBlockParam::from_url("https://example.com/photo.jpg");
let c = ImageBlockParam::from_base64("iVBORw0KGgo=", Base64ImageSourceMediaType::Png);
let d = DocumentBlockParam::from_file_id("file_abc123");
```